NetSuite AI Companion, a Claude-compatible plug-in, guides AI assistants that use NetSuite AI Connector in five areas, according to its marketplace listing. The first is the correct order in which to select tools, and the second is how output is formatted. NetSuite domain knowledge is the third. The fourth covers multi-subsidiary and currency handling, and the fifth is SuiteQL safety guardrails.